Claude Ship setup proceeds one agent at a time in one repository, in a fixed order: Code Review first, PR Steward second, and Claude Approvals third. Code Review finds problems in GitHub pull requests, PR Steward pushes fixes, and Claude Approvals applies an approval policy. The settings are at Organization settings > Claude Ship on Team and Enterprise plans and need an Owner role or the Claude Ship Admin permission. PR Steward and Claude Approvals are in public beta.